**Q: How does an action in the Email Agent Demo look up messages? I'd like to list the inbox and search too.**

Use `context.emailAPI`. In Anthropic's Email Agent Demo, each action's handler receives an `ActionContext`, and its `emailAPI` gives read access to email through five methods. `getInbox` takes options such as `limit` and `includeRead`. `searchEmails` searches by criteria such as `from`, while `searchWithGmailQuery` takes a Gmail query string. `getEmailsByIds` fetches several emails by ID and `getEmailById` fetches one. The calls below are separate examples:

```typescript
await context.emailAPI.getInbox({ limit: 30, includeRead: false });
await context.emailAPI.searchEmails({ from: "sender@example.com" });
await context.emailAPI.searchWithGmailQuery("from:sender after:2024/01/01");
await context.emailAPI.getEmailsByIds(["id1", "id2"]);
await context.emailAPI.getEmailById("email-id");
```